The `standup` command is part of the partner-built Slack plugin in the GitHub repository anthropics/knowledge-work-plugins, where it is defined in the file `partner-built/slack/commands/standup.md`. It generates a standup update, a short report of finished work, upcoming work and blockers, from the user's recent activity in Slack. The file opens with this front matter:

```
---
description: Generate a standup update based on your recent Slack activity
---
```